An admin at a publishing house marked an old style-guide plugin as unavailable, yet editors report that Claude still uses it in Slack. The developer who maintains the setup suspects a bug.

The likely explanation is a Claude Tag Bundle, which gives Claude tools in the Slack channels and workspaces it is attached to and can load plugins into Claude's sessions. A plugin held in a Bundle can go on loading even when its installation settings make it `not_available`, and the same is true when they limit it to a group of members.

Stopping it means removing it everywhere it was added: pipeline lists, each Bundle that holds it, and other attachments in claude.ai. Bundles can be edited through the Claude Tag API, a beta for Claude Enterprise organizations only. After the cleanup, a session that is already running might still keep the plugin.